**Q: A colleague says the always-on scanning in Claude Security came out for every Claude plan and switched on automatically. True?**

No, on both counts. Anthropic announced the continuous-scanning version of Claude Security on October 21, 2026 as a public beta for Claude Enterprise customers, and its changelog tagged the release with the Enterprise account type. Turning it on is an admin's job: admins enable it in the admin console. This is the version that follows repositories as code changes instead of waiting for someone to start a scan, and that stays on each finding until it is fixed. An Enterprise organization that wants to use it needs one of its admins to enable it there.